**Q: I maintain a PHP tool built on user profiles. Can I get the list alphabetically, and when did workspace and external user fields appear?**

The Anthropic PHP SDK added these over three releases:

- **0.45.0 (2026-08-31)** added sorting of the user profile list by name with `order_by=name`.
- **0.48.0 (2026-09-10)** added the `user-profiles-2026-09-04` beta value and `external_user_details` on user profiles.
- **0.49.0 (2026-09-15)** added a `workspace_id` parameter to the user profiles methods.

Name sorting needs only 0.45.0, while 0.49.0 was the first version with all three. User Profiles were later made generally available in version 0.60.0 (2026-10-20).